**`API_TOKEN`: how the setup token reaches the setup container**

`API_TOKEN` is the environment variable that carries an Owner's setup token to the setup component of a Claude Enterprise MCP tunnel on Docker Compose. In the "Setup token" option, a subshell reads the pasted value at a prompt, exports it, and passes it with `-e`:

```bash
(
  printf 'Setup token: '; read -rs API_TOKEN; echo
  export API_TOKEN
  docker compose run --rm -T -e API_TOKEN setup </dev/null
)
```

Setup writes its certificate authority (CA) and the proxy's server certificate to `data/`, keeping any CA that it finds there. It adds the CA through the tunnel certificate API, which is in beta.